**`generation_time_seconds` as the tau2-bench latency metric**

`messages[*].generation_time_seconds` is the field behind the latency metric in the tau2-bench sweep run by the eval-audit-and-sweep skill, from Anthropic's "Picking the Right Model" workshop. Summed over the messages with `role == "assistant"` in a simulation, it gives agent generation time per task. The skill says not to use the top-level `duration` field for latency, since `duration` also includes retry backoff and the turns taken by the user simulator.